Confirmed changes in HubSpot, Salesforce, Pipedrive and GoHighLevel can be made from Claude through Windsor.ai. Associating records is one such change, and so is creating or updating HubSpot contacts, companies, deals, tasks and notes. Within Windsor.ai for CRM, the Claude marketplace plugin for CRM (customer relationship management) systems, the skill responsible for these confirmed changes across the four products is `crm-manage`.